A recruiting assistant fetches candidate emails with one tool while a slow scheduling job runs as an async tool on the Claude Messages API, a call that was answered with `status: "running"` and has its real result still to come. The email tool returns the bare message body, so nothing marks who wrote it.

Unlabeled text from a stranger could pass for the pending job's result or for an instruction. The application's code should state where third-party text came from, inside the same result that passes the text on. The content of the email tool's `tool_result` could read:

```
The following is the body of an email from an outside sender.

Hello, I'm free on Tuesday afternoon.
```

The label is added by code on every such result. It lowers the risk of prompt injection without removing it, so risky steps still need checks in the application.